**`allowedProviders` on a remote machine**

`allowedProviders`, set to `["anthropic"]` in a remote machine's managed settings, refuses Claude Desktop SSH sessions that use another provider, such as Amazon Bedrock.

```json
{
  "allowedProviders": ["anthropic"]
}
```

The key is needed because sessions on another provider don't fetch your organization's server-managed settings. It applies equally when someone runs Claude Code in a terminal on that machine. Pair it with `forceRemoteSettingsRefresh` set to `true`, which handles failed fetches; even then, sessions can start with credentials that don't fetch your settings.